Sponsorship from one Lead Maintainer, or from no fewer than two Core Maintainers, must cover both a Model Context Protocol (MCP) group and the people who lead it. The individual also has to hold at least the Member role, show lasting engagement with what the group covers, communicate and facilitate well, and represent several viewpoints fairly. Meeting these conditions is what it takes to become a Working Group Lead or Interest Group Facilitator according to the MCP Contributor Ladder (SEP-2148, 2026-01-15), a Final proposal preserved as the record of the accepted design.